A value placed in a local configuration file, or sent by a bootstrap server or the Admin Console, did nothing for two settings that Claude Desktop introduced on 2026-11-12 in v5.11492.0. Enforcement of Required organization for Claude Console sign-in counted only when it was in a device profile, under `enforceConsoleSignInOrgList`. The list of sites to which the built-in browser and preview panes send a client certificate was also ignored in per-user Windows policy. The app took that list at launch, solely from machine-wide device management, under `builtinBrowserClientCertificateHosts`.